**What should I have installed before trying Claude on Bedrock from Python?**

For a first reply from Claude in Amazon Bedrock through the bedrock-mantle endpoint (one of Bedrock's two web addresses for reaching Claude), you need three things before you begin:

- An AWS account, which is where the calls are made from and where the usage is billed.
- Python 3.10 or later.
- The AWS CLI, the tool for using AWS from a terminal. You use it to sign in.

An Anthropic API key is not on the list, because Claude in Amazon Bedrock uses your AWS sign-in. If your Python is older than 3.10, upgrade it first, and install the AWS CLI before you reach the sign-in steps.